Reordering two JSON keys, swapping one tool for another, or letting a timestamp tick forward is enough to lose cached work in the Claude API. Call the position of the first altered byte N: each `cache_control` breakpoint located at N or beyond is invalidated. A breakpoint is the marker that defines how far into the prompt a cache entry extends. The sensitivity comes from how the prompt cache key is formed, namely from the exact bytes of the rendered prompt up to each breakpoint.